# One path, three methods: reading, re-pointing and deleting a plugin

The Plugins API lets a Claude Enterprise organization manage its plugins with an Enterprise Admin API key. It is not available to Claude Platform (Claude Console) organizations or to organizations with HIPAA readiness enabled. Three of its operations share the path `/v1/organizations/plugins/{plugin_id}`, and the HTTP method decides what happens.

**`GET` reads.** It returns a single plugin and requires `read:plugins`. In the Python SDK:

```python
client = anthropic.Anthropic()

plugin = client.organization.plugins.retrieve("plugin_01Hq3vX8kZcN2mB7pR4tY9wL")
print(f"name: {plugin.name}")
```

**`POST` re-points.** A plugin holds versions, each an immutable snapshot of one upload, and the *served version* is the one that members receive. With `write:plugins`, a `POST` selects a different one. Naming an earlier version is a rollback, and naming a newer one promotes a build that was stored but never served. No version is created, the response is the plugin, and members have the change before that response arrives. The operation covers organization-owned plugins only, so a member-owned plugin gets `403`. A successful call also pins the plugin, which cannot be reversed.

**`DELETE` destroys.** Also under `write:plugins`, it permanently removes the plugin, every version and all their files, exactly as an administrator's delete in claude.ai does. There is no undo, and a single version cannot be deleted by itself.

The reach of `DELETE` depends on the marketplace. Any plugin in a `manual` marketplace can be deleted, a member's included, even when that member has left the organization. An organization-owned plugin loses its installation settings. A member-owned plugin has its shares withdrawn and vanishes for its owner as well. For a marketplace synchronized from Git the answer is `400`, and the plugin has to be removed from the repository, or the marketplace removed in claude.ai.